Kwame teaches a programming workshop and projects his Claude Code terminal for the class. He wants certain lines of Claude's replies rewritten on screen and the rest left exactly as they are.

A MessageDisplay hook does this. Claude Code passes it each batch of new lines in the `delta` field, and the hook can return replacement text in `displayContent`. That field goes inside `hookSpecificOutput`, together with the event name:

```json
{
  "hookSpecificOutput": {
    "hookEventName": "MessageDisplay",
    "displayContent": "Plan for today:\n"
  }
}
```

Claude Code shows this text in place of the batch's `delta`. For batches he doesn't want to touch, Kwame's script omits `displayContent`, and the original text is displayed. The replacement affects only the screen: the transcript and what Claude sees keep the original wording, and verbose mode shows the original too.